A craft brewery wants its sales staff's permissions in Claude to follow the teams they belong to. The developer plans to switch them over by script, using a key created earlier for adding and removing people in the brewery's Claude Enterprise (claude.ai) organization.

The fitting organization role is `managed`, whose holders get permissions from the custom roles attached to their groups. That link to groups is why the Admin API demands a second scope: assigning `managed` needs `write:rbac_groups` on top of `write:members`. With an Enterprise Admin API key holding both, the Python SDK call is:

```python
client = anthropic.Anthropic()

user = client.organization.users.update("user_01AbCdEfGhIjKlMnOpQrSt", role="managed")
```

Only `user` and `managed` can be assigned through the API, whether on a role update or when creating an invite. If the identity provider manages roles (advanced SSO or advanced SCIM provisioning), role updates return 400.